**Q: I'm new to this. When a Claude model launches, some companies seem ready on day one. Do they get it ahead of time?**

A small group does. According to Anthropic's February 9, 2026 article on early testing of Claude Opus 4.6, some customers get access days before a new Claude model goes live. What they receive are pre-production research models, and they test them against real workloads. The testing is meant to answer three questions: what the model is great at, where it breaks, and whether it is ready to ship to the customer's own users the moment Anthropic launches it publicly. Anthropic describes the review window as tight, with teams clearing their calendars and setting up war rooms.